Marisela builds the billing module at a small logistics firm. Claude writes her code quickly, but she keeps finding typos, broken imports and failing edge cases herself, then pasting the errors back into the chat. Her afternoons go to relaying error messages.

Claude Academy's AI-native SDLC (software development life cycle) playbook calls the fix a feedback loop. The rule is to always give Claude a way to verify its own work, whether that is tests, a build, or a screenshot diff. With such a check available, the session examines its output and corrects its own mistakes before an engineer sees them.

Setting the loop up falls to the engineer running the session. In this case that is Marisela: she provides the tests or the build, and Claude runs them as it works.